**Q: Got a 400 from the Claude Messages API with `available_tools_limit_exceeded`. I don't have that many tools. Could bulky ones trigger it too?**

Yes, size counts as well as number. The Claude Messages API returns HTTP 400 with `error_code: "available_tools_limit_exceeded"` when the tools available after a message exceed a limit on their number or their size. The condition concerns the set of tools available after a message, so that set is the one to examine. The error's `details` is an `AvailableToolsLimitExceededErrorDetails` object, whose one field repeats the code:

```json
{"error_code": "available_tools_limit_exceeded"}
```

It has no field saying which of the two limits was exceeded.